**Q: Simplest possible approach: just send another `output_config.effort` value on turn five. Does that work with Claude, and what's the catch?**

It works. In the Messages API, top-level `output_config.effort` applies to the whole request, so a new value on the next request runs that later part of the conversation at the new level. The catch concerns prompt caching. Top-level effort shapes the rendered prompt, which means that changing it between requests can invalidate all or part of the prefixes cached in earlier turns. If your conversation doesn't rely on caching, that cost doesn't affect you. If it does, use per-message effort, a `system` message in `messages` that sets the level and keeps the cache, on a model that supports it.